**API key object has `scope` but no `scope.workspace_id`. Bug?**

*Admin API, version `2026-10-21`. Most keys have it, a few don't, and my parser crashes on those.*

Those few are all-workspaces keys, and the response is correct. On API version `2026-10-21`, Anthropic's Admin API describes an all-workspaces key like this:

```json
"scope": {"type": "organization"}
```

That object has no `workspace_id` at all. Keys that belong to one workspace, the Default Workspace included, have the workspace's real ID in `scope.workspace_id`. Make the parser check whether `scope.type` is `organization` before reading the workspace ID. This applies to the responses for listing, retrieving and updating API keys under `/v1/organizations/api_keys`. The older `2023-06-01` version returned `workspace_id: null` for all-workspaces keys and for Default Workspace keys alike.